**I'm new to the Anthropic Terraform provider. I assume that group names have to be unique, so a second group with the same name would be rejected?**

That assumption is mistaken. On the `anthropic_rbac_group` resource, `name` is a String holding the name of the RBAC Group, and it is not uniqueness-enforced.

It is also the only argument you are required to supply, so a minimal configuration is short:

```terraform
resource "anthropic_rbac_group" "example_rbac_group" {
  name = "Engineering"
}
```

"Engineering" is only a sample value here, and you would replace it with the name you want for your own group. The provider, whose source address is `anthropics/anthropic`, is in public beta.